**Choosing a model when cost per task matters**

One way to hold down spending is to pick a smaller model and raise its effort. Before settling on that, add another candidate to the evaluation. It frequently comes close to Claude Opus and Claude Sonnet models in what each task costs, and it does so with better scores. This holds often and not always, so your own evals should decide. The candidate is Claude Fable 5.1 running at `low` effort.